**We're moving Claude Code settings from `managed-settings.json` to the Enterprise Admin Console. Where do I enter our corporate proxy and CA certificate?**

There is no place for them. The Enterprise Admin Console can't set proxy or certificate variables for Claude Code in the terminal or in VS Code. Once you remove the managed settings that used to supply them, each developer sets `HTTPS_PROXY` or `NODE_EXTRA_CA_CERTS` on their own, either in their shell or in their own Claude Code settings file. Check your current managed settings for these variables before you delete anything, and put the proxy and certificate steps in the sign-in instructions that you send to developers.